**Is `status: "running"` allowed when the tool was called from code Claude wrote?**

It isn't. With programmatic tool calling, code written by Claude makes the tool call, and a call made by code can't be async. If you answer it with a result that has `status: "running"`, the Messages API returns a 400 `invalid_request_error` containing ``a `tool_result` for a call made by a program``, before Claude is called.

Send a final result in place of the running one. Keep an eye on timing: the code waits about 4 minutes for the result. Work that finishes sooner gets one final result when it's done. Longer work gets one final result within that window, stating that the work continues.